Zero Data Retention (ZDR) does not cover multiagent orchestration in Claude Managed Agents, the beta feature for coordinating multiple agents within one session. The feature is listed as not eligible, with one exception: self-hosted Managed Agents under Legacy ZDR. A Managed Agents session is a stateful resource, and its transcript persists until you delete it.